Suppose a TypeScript app wants users to see each card layout rendered in HTML while Claude asks them to pick one. With the Claude Agent SDK, the app reads the markup inside its `canUseTool` callback at `input.questions[].options[].preview`, allowing for `undefined` on options without a mockup. Two query options make this work for the `AskUserQuestion` tool: the callback itself, and `previewFormat: "html"` nested under `toolConfig.askUserQuestion`.

```typescript
query({
  prompt: "Help me choose a card layout",
  options: {
    toolConfig: { askUserQuestion: { previewFormat: "html" } },
    canUseTool: async (toolName, input) => {
      return { behavior: "allow", updatedInput: input };
    }
  }
});
```